**Skill, hook, and pull request check**

In Claude Code, a skill and a hook enforce a policy with different strength. The skill, which is written instructions in `SKILL.md`, makes violations rare. The hook, which runs on each action that matches it, makes them close to impossible. The hook catches a violation at the edit, while the same check run on the pull request catches anything that reached the branch another way.